Basic chat with Claude works from the start in the Claude Academy MCP chatbot project, so learners do not have to write that part. What they add over the following videos of "Claude with Google Cloud's Vertex AI" is the MCP server side and the document management features that make the chatbot document-aware. The download that supplies the ready-made chat functionality is the starter project, `cli_project.zip`.